**The key exists in Azure: what is left for the CLI?**

With Anthropic's service principal created and the key made, one Azure CLI task remains for Claude CMEK (customer-managed encryption keys): granting access to that specific key, not to its vault. First capture the vault's `id`, then append `/keys/` and the key name to form the scope.

```bash
VAULT_ID=$(az keyvault show --name <your-vault-name> --query id -o tsv)

az role assignment create \
  --role "Key Vault Crypto Service Encryption User" \
  --assignee-object-id <sp-object-id> \
  --assignee-principal-type ServicePrincipal \
  --scope "${VAULT_ID}/keys/<your-key-name>"
```

Replace `<sp-object-id>` with the `id` of Anthropic's service principal. The role being granted is named "Key Vault Crypto Service Encryption User".